December 24, 2026 at 11:59pm PT is the deadline for a one-time chance to clear Claude usage, and an unused chance expires then. Having it at all requires a plan that started, or a seat that was added, before 10am PT on December 21, 2026, outside HIPAA-enabled organizations. Downgrading to a smaller plan blocks its use. Crossing into or out of a Team plan puts it at risk, as does rebuying a plan that ended. This is the limit reset included in the Holiday 2026 usage promotion.